**What can the Admin API do with API keys?**

*I planned to have a Python job create fresh API keys for each new service through the Claude Admin API. Autocomplete isn't showing me a `create`. Wrong accessor?*

You probably have the right accessor, but it has only two methods. `client.beta.organization.api_keys` offers `list` and `update`, backed by `/v1/organizations/api_keys`. The `ant` CLI spells the resource with a hyphen: `ant beta:organization:api-keys list` and `ant beta:organization:api-keys update`. TypeScript uses `apiKeys`.

One detail matters when reading the responses. On API version `2026-10-21`, a key no longer has a `workspace_id` field, and no error reports its absence. Read `scope` instead: `scope.workspace_id` holds the key's workspace, and an all-workspaces key has `scope: {"type": "organization"}`.